Two is the largest number of non-archived certificates that a single MCP tunnel can hold. The limit is stated in terms of non-archived certificates, meaning those whose `archived_at` value is `null`. It applies when adding a public CA certificate with `POST /v1/organizations/tunnels/{tunnel_id}/certificates`, the deprecated beta operation in the Claude Admin API known as Create Tunnel Certificate, which `/v1/tunnels` supersedes.